**Troubleshooting: "I can't find the option" in Claude for Foundation Models**

*Symptom.* While using Claude from Swift through Apple's Foundation Models framework, you search `ClaudeLanguageModel` and `LanguageModelSession` for a way to set a stop sequence, send a beta header, or use the Files API, and nothing turns up.

*Cause.* These omissions follow from the design of Claude for Foundation Models, the beta Swift package that provides the integration.

- **Stop sequences:** not available, because Apple's provider protocol has nothing that represents them.
- **Beta headers:** not available through the package. The `headers` passed to `.proxied` exist so that your own proxy can authorize the caller.
- **Files API:** not available through the package. Images are a separate matter: on models whose capabilities include image input, you pass image content through the framework's standard session API, and the package converts it to the Claude API's image format.

*Confirming it.* The `ClaudeForFoundationModels` repository at https://github.com/anthropics/ClaudeForFoundationModels holds the package's source and a runnable example, so you can inspect what it exposes and compare your setup with working code.

*If the problem is a real bug.* When a supported feature such as streaming or tool calling misbehaves, file a report in the repository's issue tracker. Bug reports through GitHub issues are welcome. Don't prepare a patch for submission, since external pull requests are not being accepted while the beta lasts.

*If you need the missing feature.* Move that request to a path with direct Messages API access. Anthropic's Client SDKs provide that in other languages.